Once a chat, file, project, or code artifact is deleted through Claude's Compliance API, it is gone permanently. That is why a workflow that both reads and deletes should not run on a single credential. Give reading its own Compliance Access Key, so that exposure of that key cannot lead to deletions, and reserve a second key for removal. The scope to select on the second one is `delete:compliance_user_data`.